**Q: At what point does a chat start being charged as Claude Science? The moment I turn the plugin on?**

Turning it on isn't the trigger. With the Claude Science plugin in Claude, the switch happens when Claude uses one of the plugin's tools or skills in a chat. From that point, the rest of that reply counts as Claude Science spend. The unit is the reply, so a reply that doesn't use the plugin counts as Chat or Cowork spend.

Two exceptions apply even when Claude does use a plugin tool or skill. Plugin use in organizations with restrictions such as HIPAA or customer-managed encryption keys counts as Chat or Cowork spend, and so does plugin use before December 18, 2026.